When does the instruction become known: before the conversation starts, or while it is under way? That question picks between the Claude API's two homes for operator instructions. Something known up front belongs in the top-level `system` parameter of the request. Something that arrives later, like injected state, can be added to the `messages` list as a `{"role": "system", ...}` entry, provided the chosen model supports such entries, which not all models do. The later-arriving kind is called a mid-conversation system message.